Every Friday evening, Marguerite's export job saves its place in a long transcript, and every Monday it tries to resume from there and fails with a 400.

The saved place has expired. When a client pages through `GET /v1/compliance/apps/sessions/local/{local_session_id}/messages` in the Claude Compliance API, the retention boundary, the cutoff at or before which turns are never returned, is pinned on the first page of the walk. That pinned boundary is honored for 24 hours. A cursor older than that, meaning a `next_page` token passed back as `page`, is rejected with an explicit 400.

Marguerite's fix is to discard the stale token and restart the walk by requesting the first page without `page`. The new walk reads under the current retention boundary. Scheduling the job to finish each session within 24 hours avoids the error.